`401`, `403`, `429` and `503` have the following meanings on the Access Transparency transparency log endpoints (beta):

- `401`: The key is invalid, deactivated or expired.
- `403`: The key does not have the required scope.
- `429`: The request was rate limited. The limit is the Compliance API's, shared for each parent organization, so honor `retry-after`.
- `503`: The log is temporarily unavailable, so retry with backoff.

Every endpoint, even those that return text or binary data, delivers these in the standard Compliance API JSON error envelope.